**The `foreign_prefix` pattern is a keying bug**

The failure pattern `foreign_prefix`, reported together with `kind=unrelated`, comes from the Claude API's preserved-thinking check. On models such as Claude Opus 5.5 and Claude Haiku 5.5, each `thinking` block's `signature` records the conversation that produced it. This pattern means the block was produced in some other conversation altogether. It points at the code that decides which stored history belongs to which session, and it does not indicate an edit to earlier turns. The repair is to correct the session key.